A helper function built to send one changed field at a time handles most edits to Claude's host rules, because omitted fields keep their values. It falls short when a refused host should become reachable, or a reachable one refused, by flipping the same rule. In the beta Claude Tag API for Claude Enterprise organizations, that flip is a switch between allow and block on a Bundle's domain entry, and the update needs more fields than a simple match adjustment does.